`prefix_mismatch_behavior` is the only key that the preserved-thinking migration probe leaves in place under `block_binding`. The probe replays captured Claude Messages API requests, with the beta header `thinking-binding-controls-2026-08-01`, to test whether replayed `thinking` blocks still match their history. Any other key found in that object is removed, and the probe says which one it took out. The field name therefore needs this exact spelling:

```json
"block_binding": {"prefix_mismatch_behavior": "drop_block"}
```